**My string match for Claude's "interrupted" notice fails with `display: "titles"`. Why?**

A trailing newline is the likely cause. On models that write progress updates (beta) as `thinking` blocks, such as Claude Mythos 5.2, a response that stops on `max_tokens`, `model_context_window_exceeded` or `stop_sequence` shortly after a tool call or result can end in an update standing in for unfinished work. Its content depends on the thinking `display` value:

| `display` | Block text |
|---|---|
| `"updates"` or `"summarized"` | Exactly `This part of the response was interrupted before it finished.` |
| `"titles"` | The same sentence followed by a newline |
| `"omitted"` | Empty |

Under `"omitted"` there is nothing to match. With Resumable Messages turned on, the block doesn't appear.